**Extended thinking on the Claude API: can `budget_tokens` equal `max_tokens`?**

No. The thinking budget, `budget_tokens`, has to be strictly smaller than `max_tokens`. If it is equal or larger, the request fails with a 400 validation error (`invalid_request_error`). Lower the budget or raise `max_tokens`, keeping `max_tokens` within the model's limit.

Check your model too. On Claude Opus 5.6, Claude Sonnet 5.6, Claude Opus 5.5, Claude Opus 5, Fable 5/5.1/5.2, Opus 4.8 and Opus 4.7, `thinking: {type: "enabled", budget_tokens: N}` has been removed, so sending it returns a 400 whatever the number. Those models take this setting in its place:

```
thinking: {type: "adaptive"}
```